A developer on an internal tools team at a logistics firm is asked to write a script that pulls records of how staff use Claude, instead of having someone collect them by hand. He wants to know whether that data can be reached from code, and who has to approve it.

The Claude Compliance API answers the first question. It offers programmatic access, meaning access from software, to an organization's usage data. That data falls into four kinds: activity events, chats, files and projects.

On the second question, the access is given to the organization's Primary Owners, and Primary Owners are also the ones who turn the Compliance API on. The developer's first step is therefore to find out who holds the Primary Owner role at his firm and ask that person to enable it.